Gradual traffic migration is a Claude Opus 5.6 checklist step for the Claude API. It says to move heavy traffic over to the new model gradually. The platform condition matters, because the item names the Claude API specifically. The starting model does not matter: the step is listed for Claude Opus 5.5, for earlier Opus models, and for Claude Sonnet 5 or later.